`OfAuto` and `OfEnabled` share a trait in the Go SDK for Claude Managed Agents: each is selected with a pointer to an empty struct. The first chooses the `auto` permission policy (Go SDK 1.72.0+), under which tool calls can pause for approval; answer `deny` when unattended and never `allow` them all. The second turns on async tools for a session.

```go
OfAuto: &anthropic.BetaManagedAgentsAutoPolicyParam{},              // inside PermissionPolicy
OfEnabled: &anthropic.BetaManagedAgentsSessionAsyncToolsEnabledParams{}, // inside AsyncTools
```